A developer at a furniture retailer has added a customer support widget to the store's website, and it does nothing when clicked. She is ready to spend the afternoon stepping through code, but she would like a short list of basics to rule out first.

The Contact Center Web 5-Minute Preflight Runbook is that list. It is a checklist for Zoom Contact Center web integrations, and it opens with the instruction "Use this before deep debugging." It ships in the partner-built Zoom plugin, a Claude plugin for planning, building and debugging Zoom integrations, in Anthropic's knowledge-work-plugins GitHub repository. She can find it at:

```
partner-built/zoom-plugin/skills/contact-center/web/RUNBOOK.md
```

She works through its checks on credentials, lifecycle order and event handling, and she moves to deep debugging only if the problem survives them.